An accountant at a payments startup wants all money arriving in a Solana wallet summarized once a month, and she needs the exact values that express "monthly", "incoming" and "Solana".

The tres-rollup-rules skill in the TRES Finance plugin for Claude Code lists the allowed values for a rollup rule, which aggregates repetitive sub-transactions into one entry per interval:

- `interval` is `DAY` or `MONTH`.
- `balanceFactor` gives the direction: `INFLOW` is incoming (+1) and `OUTFLOW` is outgoing (-1).
- `platform` is an uppercase value such as `ETHEREUM`, `BASE`, `SOLANA` or `BITCOIN`.

Her rule uses `interval: MONTH`, `balanceFactor: INFLOW` and `platform: SOLANA`. These values are GraphQL enums, so in the query they are written bare and not as quoted strings. A daily rule for outgoing Base activity would use `DAY`, `OUTFLOW` and `BASE`.